Support tickets at early Stripe were handled on rotation by people whom Patrick and John Collison had over to their apartment, as John Wang recalled in an Anthropic customer case study. Building support systems at Stripe is where Wang and his fellow founders encountered firsthand how hard it is to keep service personalized and high in quality at scale. The support operations company they founded, which uses Claude, is Assembled.